A working `runc` setup for self-hosted Claude Managed Agents on Kubernetes shows three signs: the RuntimeClass has `runc` as its handler, the session's pod lists `runc` under `RUNTIME`, and a sandbox node appears under `NODE`. A sandbox has to exist for the check, so run a session beforehand. The handler comes from `kubectl get runtimeclass runc`, and the other two signs come from the pods labeled `anthropic.com/role=sandbox`:

```bash
kubectl -n cma get pods -l anthropic.com/role=sandbox \
  -o custom-columns=NAME:.metadata.name,RUNTIME:.spec.runtimeClassName,NODE:.spec.nodeName
```